**Building a history sidebar for an internal agent tool**

Priya maintains a small Python web app that runs Claude agents for her team. People keep asking for a sidebar of earlier conversations, and she has been logging titles and dates into a spreadsheet by hand.

The Python Agent SDK (`claude_agent_sdk`) already provides this metadata. Its `list_sessions()` function returns one `SDKSessionInfo` object for each past session, meaning an earlier conversation with the agent. Three properties always have a value: `session_id` (`str`), `summary` (`str`) and `last_modified` (`int`). Seven others can be `None`: `file_size`, `custom_title`, `first_prompt`, `git_branch`, `cwd`, `tag` and `created_at`. Her sidebar can rely on the first three and should supply a fallback for the rest.

```python
from claude_agent_sdk import list_sessions

for s in list_sessions(limit=20):
    print(s.session_id, s.summary, s.last_modified, s.tag or "untagged")
```